`hashes` is the array of strings in a `transparency_log_inclusion_proof` response that holds the proof itself. Each entry is a base64 sibling hash, and together they form the audit path through the log's Merkle tree, ordered from the leaf (the event) up to the root. The array comes from `GET /v1/compliance/transparency_log/inclusion`, part of the beta transparency log for Access Transparency in the Compliance API. Check the path against the event bytes that you fetched from the Activity Feed.